`"tool_use"` in the `stop_reason` of a Claude API on-demand compaction response (beta `compact-2026-09-04`) signals that the model called a tool when it should have written the summary, so `content` is empty. Resend the request with `instructions` that forbid tool calls. Every custom summarization prompt should carry that direction and also spell out what the summary has to retain.

```json
{
  "compaction": {
    "type": "summarize",
    "instructions": "Keep every table name chosen so far and the user's open question. Do not call tools; respond with the summary text only."
  }
}
```